An IT helpdesk bot gives Claude web fetch plus its own `run_command` tool. Asked to read an article and check a machine, the reply shows a fetch call with no page content, and the developer suspects the fetch failed.

The fetch has been deferred. When Claude calls a server tool (run by Anthropic) and a client tool (run by the developer's code, whether user-defined or an Anthropic-schema tool such as Bash) in one group of parallel calls, the Claude API does not run the server tool yet. It returns immediately so the client tool can go first. The stop reason is `"tool_use"`, not `"pause_turn"`, and the server tool has no result block:

```json
{
  "stop_reason": "tool_use",
  "content": [
    {
      "type": "server_tool_use",
      "id": "srvtoolu_01HxbWnMRmbWyMfUtJKC45rA",
      "name": "web_fetch",
      "input": { "url": "https://example.com/article" }
    },
    {
      "type": "tool_use",
      "id": "toolu_01PjgRJLbXrXEMZwDNYLnBqk",
      "name": "run_command",
      "input": { "command": "uname -a" }
    }
  ]
}
```

The fetch runs once the bot returns its `tool_result`.